**The Linear plugin for Claude Code**

The Linear plugin is an issue tracking integration that links Claude Code to Linear, a platform for tracking issues in software projects. It appears in the Claude plugin marketplace, and its listing is at claude.com/marketplace/plugins/linear. Through that connection, Claude Code can work with the issues held in a user's Linear workspace, including creating them and changing their status.